**Q: All I have is a `session.id` from a Claude Managed Agents run. Can I turn that into something I can open in a browser?**

You can build the URL of the session's trace from it. The pattern is `https://platform.claude.com/workspaces/default/agents/sessions/{session.id}`, which in Python is one f-string:

```python
print(f"Trace: https://platform.claude.com/workspaces/default/agents/sessions/{session.id}")
```

Check the segment after `/workspaces/` before relying on the link. The word `default` is correct when your API key is in the Default workspace. If the key belongs to any other workspace, replace `default` with that workspace's ID and leave the rest of the path as it is. The final segment is the `id` of the session object that `client.beta.sessions.create` returned.